**Design note: why the Managed Agents Python tool loop rebuilds state on every connection**

Streams drop and processes restart. Anthropic's reference custom tool loop for Claude Managed Agents (Python 3.11+, `anthropic` 2.19.0+) handles both cases the same way, by deriving each tool call's state from the session's own events. In the code, `sessions` is `AsyncAnthropic(max_retries=10).beta.sessions`, and `track` folds one event into local state.

```python
async with await sessions.events.stream(session.id) as stream:
    if (await sessions.retrieve(session.id)).status == "terminated":
        break
    seen.clear()
    calls.clear()
    states.clear()
    done = False
    async for event in sessions.events.list(session.id):
        track(event)
```

*Ordering.* The stream opens first and history is listed second. In the reverse order, an event emitted after the listing but before the stream opened would reach neither.

*Termination check.* A session whose retrieved status is `"terminated"` ends the loop right there.

*Full replay.* For any other status, the seen IDs, tracked calls and call states are emptied and rebuilt from the entire history. Nothing carries over from what a previous stream happened to deliver.

*Overlap.* Opening the stream early means an event may show up in both the history and the stream. The `seen` set filters repeats by `event.id`. An ID enters that set only when the event has `processed_at`, so an unprocessed event can be handled again later. An unprocessed `user.tool_confirmation` is skipped entirely: it is merely queued, and the server may yet drop it.

*One decision per call.* Confirmations are stored with `states.setdefault(event.tool_use_id, event.result)`. The earliest processed confirmation therefore stands as the decision, whoever sent it, and later ones don't replace it. An approval from another client, or from an earlier run of the same process, is honored after the replay.

One consequence falls on tool authors: a tool that was running when the process died runs again, so tools must be safe to repeat.